**Which Linked billing requests need a beta header**

A developer who charges Claude API usage to a customer's Claude organization with Linked billing doesn't have to add a beta header to every call. The test is whether the request includes `billing_policy`. If it does, the beta header goes with it; if it doesn't, the header can be left off. Linked billing is in beta on the Claude API, and the header value is `user-profiles-billing-2026-10-01`.